In a bike-rental support tool, the agent asks the company's own server for a booking record. The client sees the agent pause, closes its loop and never supplies the record, so the customer gets no reply.

This pause has a name in Claude Managed Agents: a `session.status_idle` event with `stop_reason.type` equal to `requires_action`. The agent is waiting on a client-side event. That can be a tool confirmation (`user.tool_confirmation`, which allows or denies a call) or a custom tool result (`user.custom_tool_result`, the output of a tool that the client runs). Here the client should run the lookup, send the result and keep reading.

In TypeScript, with `stream` from the beta `client.beta.sessions.events.stream(session.id)`:

```ts
for await (const event of stream) {
  handle(event) // your code: answer pending tool calls here
  if (event.type === 'session.status_terminated') break
  if (event.type === 'session.status_idle') {
    if (event.stop_reason.type === 'requires_action') continue
    break
  }
}
```